**Q: I'm new to this. Our CRM is hooked up to Claude, but what do I actually type to get useful prep for a deal?**

Cover two things: the deal you're working and what you want to learn from similar ones. For the deal, give the industry, company size, value, product of interest and the buyer's worries. For the lessons, ask how long such deals take, what they usually close at, which issues come up and which reps have handled them. For example:

```
Healthcare deal, mid-market, about 180 employees, roughly $60K. They want
our patient engagement platform but worry about integration and
implementation time. Find similar healthcare deals from the last year or
two: cycle length, usual closing price, common issues, and reps I should
talk to.
```